A summer-camp scheduling tool gives its agent a fresh container for notes for each camp session, then shelves or discards the container afterward. The developer wants one backend identity to handle the full cycle.

On Claude Models on Google Cloud (Anthropic managed), that container is a memory store, and each step on the whole store has its own IAM permission:

| Step | Route | Permission |
| --- | --- | --- |
| Create | `POST /v1/memory_stores` | `memoryStores.create` |
| Update | `POST /v1/memory_stores/{memory_store_id}` | `memoryStores.update` |
| Archive | `POST /v1/memory_stores/{memory_store_id}/archive` | `memoryStores.archive` |
| Delete | `DELETE /v1/memory_stores/{memory_store_id}` | `memoryStores.delete` |

All four are in `roles/claude.user` and `roles/claude.admin`, so the User role covers the cycle without the organization-level permissions that Admin adds. `roles/claude.viewer` has none of the four and would get HTTP 403 at the first step.